**Looking up one encryption key setup by its ID**

Marisol, a platform engineer at a logistics firm, finds an identifier starting with `ekey_` in a handover note from a colleague who has moved teams. She wants to see what that one entry contains in her company's Anthropic organization.

The Claude API's Get External Key endpoint answers this question. It retrieves a single external key config in the caller's organization by ID:

```
GET /v1/organizations/external_keys/{external_key_id}
```

An external key config is a CMEK configuration that belongs to the organization. Marisol puts the identifier from the note in place of `{external_key_id}` and sends a GET request. The lookup covers the organization of the caller, so she calls it with credentials from the organization that owns the config. One request returns one config, as an `ExternalKey` object.